**Q: As far as I can tell, the GrowSurf plugin for Claude can add people to a referral program but has no tool for removing them. True?**

That is mistaken. The GrowSurf plugin for Claude includes `growsurf_bulk_delete_participants` as well as `growsurf_add_participant`, so its listed tools cover both adding and deleting participants. Three more tools belong to the same participant and referral group: `growsurf_email_participant`, `growsurf_create_mobile_participant_token` and `growsurf_cancel_delayed_referral`. By their names, they email a participant, create a mobile participant token and cancel a delayed referral. The plugin's Claude marketplace listing describes managing participants and tracking referrals as things you can use Claude for once your GrowSurf account is connected.